**Google Cloud's "Anthropic Claude models on Agent Platform" page**

"Anthropic Claude models on Agent Platform" is a Google Cloud page that lists which Claude models each Google Cloud region offers, along with the retirement dates of those models. Its address is https://docs.cloud.google.com/gemini-enterprise-agent-platform/models/partner-models/claude. Developers consult it when they use Claude Models on Google Cloud (Google managed), the offering that Google operates as part of Google Cloud's Agent Platform. The same page also gives the steps for setting up a Google Cloud project that can use Agent Platform.